`adaptive` is the thinking type to pair with `block_binding` on a Claude model that runs the preserved-thinking check, which verifies replayed `thinking` blocks against their conversation. The object is in beta under the `thinking-binding-controls-2026-08-01` header. Two other types fail: `enabled` is a 400 on Claude Fable 5.2, and the `"between_tools"` type of Claude Sonnet 5.5 rejects `block_binding`.

```json
"thinking": {"type": "adaptive", "block_binding": {"prefix_mismatch_behavior": "drop_block"}}
```